**I'm new to the Code tab in Claude Desktop and love the side-by-side panels, but opening and closing them by hand is slow. What are the keys?**

Those panels are called panes, and the macOS shortcuts for them are:

- **Cmd+Shift+D** toggles the diff pane
- **Cmd+Shift+B** toggles the Browser pane
- **Cmd+Shift+S** selects an element in the Browser
- ``Ctrl+` `` toggles the terminal pane
- `Cmd+\` closes whichever pane has focus
- **Cmd+;** opens a side chat

For Windows and Linux, press Ctrl wherever the list says Cmd, which makes the diff toggle Ctrl+Shift+D and the side chat Ctrl+;. The terminal shortcut already starts with Ctrl, so it is the same on every platform.